A marketing consultant on Claude Pro returned from a long break and wondered why Claude Fable 5, which she remembered using without paying more, was no longer covered by her plan. She had been using a promotion that let subscribers spend up to 50% of their weekly subscription limit on Fable 5 at no extra cost. It ended on July 19, 2026 at 11:59:59 PM PT. The promotion covered Fable 5 alone; Claude Fable 5.2 and Fable 5.1 were never part of it.

On the Pro plan, and on standard seats on the Team plan, two routes keep Fable 5 available. She can use usage credits, which pay for usage beyond what her plan includes, or upgrade to the Max or Ultra plan.